**Q: Failing cases can show a dash under a metric in the claude-api skill's full eval report, can't they? I figured a dash simply meant "failed".**

A dash is not a failing score. In the Eval table of the full report viewer, every declared metric column should show a number, for failing cases as well as passing ones. Dashes mean that the runner's `grade` output is not in the `{metric_id: number}` dict form, in which each metric id maps to a numeric score. Change the runner so `grade` has that shape, then rebuild `report.html`. To verify, click into one passing case and one failing case and confirm that each metric column has a number.